When the proxy in a Claude Platform MCP tunnel stack (research preview) quits, two things are quick to check: the shape of `routes` and the permissions on the TLS key. Routes must be a name-to-URL map, as in `routes: { name: http://host:port }`, and a YAML list ends in `cannot unmarshal !!seq into map[string]string`. The key must be readable by a non-root container, which `chmod 644 data/tls.key` arranges. A key left at `0600` ends in `open /data/tls.key: permission denied`.